A technical writer, Sam, scripts a Claude Code run that looks up recent changes to a library, opens a known page, and saves notes to a file. He needs to know which abilities to pre-approve.

Three built-in tools do the work. `WebSearch` performs web searches, `WebFetch` fetches content from a specified URL, and `Write` creates or overwrites files, so an existing notes file can be replaced. Sam pre-approves tools in a script with the `--allowedTools` flag, using rules in these formats:

```
WebSearch
WebFetch(domain:example.com)
Edit(/src/**)
```

`WebSearch` takes no specifier and is allowed or denied as a whole. `WebFetch` rules match by domain. The `Edit(...)` path format applies to `Write` as well as to `Edit` and `NotebookEdit`.